Claude Fable 5.1 code could break in four ways on Claude Fable 5.2 and Claude Mythos 5.2, per the November 9, 2026 release notes:

1. With `prefix_mismatch_behavior` unset, a request failing the prefix check got a 400 error on every account.
2. Switching to another model dropped their thinking blocks, with no error.
3. The `computer_20251124` tool returned a 400 error everywhere except Amazon Bedrock.
4. As advisor tool executors, they returned a 400 error for any advisor other than Claude Fable 5.2 or Claude Mythos 5.2.